An unchanged prompt produces a higher token count on Claude Haiku 5.5 than on Claude Haiku 4.5, and a large image uses more visual tokens and so costs more. A Messages API request that never sets `thinking` also gets adaptive thinking on Claude Haiku 5.5. Budgets measured on the older model therefore do not carry over. The migration step is to count each prompt again for `claude-haiku-5-5`, recompute cost estimates, and review every `max_tokens` value.